**Q: Does `addUserMessageOfBetaContentBlockParams` have a separate beta replacement in the Claude Java SDK v3, or am I missing something?**

There is no separate beta name. In v3, the beta and non-beta builder methods that take a list of content blocks end up with identical names:

- `addUserMessageOfBlockParams` and `addUserMessageOfBetaContentBlockParams` become `addUserMessageOfContentBlockParams`.
- `addAssistantMessageOfBlockParams` and `addAssistantMessageOfBetaContentBlockParams` become `addAssistantMessageOfContentBlockParams`.
- `addSystemMessageOfBlockParams` and `addSystemMessageOfBetaContentBlockParams` become `addSystemMessageOfBlocks`.

Watch the system method, which breaks the pattern and also takes a different block type: `TextBlockParam`, or `BetaSystemMessageParam.Content.SystemMessageContentBlock` in beta. The renames cover the builders of `MessageCreateParams`, `StructuredMessageCreateParams`, `MessageCountTokensParams` and `BatchCreateParams.Request.Params`.